**Q: The body of my `SKILL.md` has a whole section on when the skill applies. Can I keep the description to a short label?**

That will likely leave your Agent Skill unused. An agent sees only each skill's `name` and `description` at startup, and it reads the rest of `SKILL.md` after the user's task has matched the description. Your section about when the skill applies is invisible at the moment the agent makes its choice.

For this reason, the description carries the entire burden of triggering. If it fails to convey when the skill is useful, the agent won't know to reach for it. Move the key points about when to use the skill into the `description` field itself, staying within the 1024-character limit that the Agent Skills specification sets.